At startup, before any skill has been activated, an agent already holds roughly 100 tokens of information about a skill, and it does this for all skills. What it loads are two frontmatter fields from `SKILL.md`: `name` and `description`. The instructions in the body and any bundled files come later. In the Agent Skills model of progressive disclosure, this initial load is level one, known as metadata.